**Five mistaken beliefs about the Anthropic TypeScript SDK**

Each claim below about `@anthropic-ai/sdk`, the TypeScript and JavaScript library for the Claude API, is wrong.

**"It only runs on Node.js."** Non-EOL Node.js versions from 20 LTS upward are one option among several. The others are Bun 1.0 or later, Deno v1.28.0 or higher, Nitro v2.6 or greater, Vercel Edge Runtime and Cloudflare Workers. Tests can run under Jest 28 or greater in the `"node"` environment. Two gaps exist at this time: Jest's `"jsdom"` environment and React Native.

**"It works in a web page out of the box."** The default setting disables browser use so that API credentials are not exposed.

**"I need to write my own interfaces for requests."** Definitions are included for all request parameters and response fields. A request object can be annotated as `Anthropic.MessageCreateParams`, and the result of `await client.messages.create(params)` as `Anthropic.Message`. Docstrings explain each method, parameter and field, and they show up on hover in most modern editors.

**"Both streaming styles cost the same memory."** `client.messages.create({ ..., stream: true })` is the lighter one. It gives you the stream's events as an async iterable and never assembles a final message. `client.messages.stream(...)` is the choice when event handlers and an accumulated message are wanted.

**"Tool helpers require Zod."** A tool's input may be described with a JSON Schema as well as with a Zod schema. Tools are then executed through the beta method `client.beta.messages.toolRunner()`, which routes the model's generated inputs to the right tool and sends the tool's result back to the model.